**One of my hillclimb attachments shows up as a download button while the others are embedded in the report. They're all local files, so what's different?**

File size is one thing to check. In the hillclimb state schema (v2), the `ref` of an `Attachment` can be a path relative to the flow root, a `data:` URI, or a URL. For paths, files under 2 MB are inlined as `data:` when the report is built. Larger files become a download chip.

The other thing to check is the attachment's `kind`, which is inferred from `ref` if you omit it. The kinds `file` and `url` are displayed as a download/open chip by design. If the artifact is a large image or PDF referenced by path, bringing it under 2 MB lets the build inline it.